A football highlights service pulls still frames from match footage, some in 1920x1080 px and some in 3840x2160 px, and asks Claude to caption them. Its engineer needs token counts for both sizes before picking a model.

Claude counts images in visual tokens (28×28-pixel patches), and the result depends on the model's resolution tier. Claude 4.7 and later models are high-resolution; all other models are standard.

| Frame size | Standard tier | High-resolution tier |
| --- | --- | --- |
| 1920x1080 px | downsized to 1456x819 px, 1,560 tokens | not resized, 2,691 tokens |
| 3840x2160 px | downsized to 1456x819 px, 1,560 tokens | downsized to 2576x1449 px, 4,784 tokens |

On a standard-tier model, both frame sizes end up at the same 1456x819 px, so the larger file buys no extra resolution. On a high-resolution model, the 1920x1080 px frame passes through intact, while the 3840x2160 px frame is still reduced and reaches that tier's 4,784-token ceiling.